# Reading the nftables egress rule for a self-hosted runner

Claude Code's self-hosted Agent Proxy, in public beta, is a proxy that you run for the runners in a self-hosted environment. The runner egress rule is the outbound network rule that allows a runner's user to reach only the proxy, with no DNS. On a Linux VM, the example rule is an nftables ruleset in the table `inet claude_runner`, which root saves as `/etc/claude-runner-egress.nft`. It is written for a runner that runs directly on the VM as the user `claude`. The `nftables` package must be installed, and traffic from containers isn't matched.

Two lines at the top of the `output` chain sort packets by user:

```text
meta skuid "claude" jump runner
meta skuid != "claude" accept
```

Other accounts keep their access, and the `claude` user's traffic goes to this chain:

```text
chain runner {
  fib saddr type != local drop
  meta l4proto { tcp, udp } th dport 53 reject
  oif "lo" tcp dport 22 reject
  oif "lo" accept
  ip daddr <monitoring-range> tcp sport 8080 ct direction reply accept
  ip daddr <proxy-ip> tcp dport 8443 accept
  ip daddr @direct_api tcp dport 443 accept
  reject
}
```

A packet with a non-local source address is dropped. DNS on port 53 is rejected over TCP and UDP, and so is SSH on loopback port 22. Remaining loopback traffic passes. The proxy is reachable on TCP 8443, addresses in the `direct_api` set are reachable on TCP 443, and anything left over is rejected.

The `8080` line lets the runner reply to monitoring that reads its health port. Fill in `<monitoring-range>`, or remove the line when no other machine reads that port. Adjust `8080` and `22` if your health or SSH port differs, and duplicate the monitoring line with `9464` for session metrics.

Loopback is largely open: a resolver on port 53 is blocked, but other local listeners stay reachable. Stop any of them that forwards traffic.